A customer of a sales-call summarizer built on the Claude API moves to a plan that doesn't include zero data retention (ZDR). The developer's offboarding script has a single step: wipe the eligibility entry from the customer's record.

The script has the wrong step at its center. On Claude Platform, you end ZDR for an end customer by no longer sending their requests with ZDR. With traffic separated by workspace, the workspace for non-ZDR traffic is the one with standard (30-day) data retention.

Deleting the mark, which is the `efs_edc_20261119` key in the user profile's `policy_attestations` (beta `platform-efs-attestation-2026-11-05`), is conditional. Remove it only if that customer doesn't also have Enterprise Frontier Safeguards through you. If they do have it through you, the mark stays on the profile. The script should change the routing first and then test that condition.